The JWT payload for the Zoom Cobrowse SDK, as shown in the Zoom plugin's customer support co-browsing guide (anthropics/knowledge-work-plugins), has six fields: `app_key`, `role_type`, `user_id`, `user_name`, `iat` and `exp`. A JWT is a signed JSON Web Token, and the payload is the data it carries. `app_key` is read from the environment variable `ZOOM_SDK_KEY`, and `role_type` is 1 for a customer and 2 for an agent.

```javascript
const payload = {
  app_key: process.env.ZOOM_SDK_KEY,
  role_type: role,  // 1 = customer, 2 = agent
  user_id: userId,
  user_name: userName,
  iat,
  exp
};
```